# Questions and Answers: Undoing a Turn in the Python Agent SDK

**Does resuming always continue the original session?**
By default it does. The `fork_session` field of `ClaudeAgentOptions` is `False`, so passing a session ID in `resume` carries on in that session. With `fork_session=True`, the resumed conversation forks to a new session ID instead.

**How do I leave out the most recent messages?**
Give `resume_session_at` the UUID of the last message you want to keep. Loading stops at that message, which is itself included. The field is used with `resume`, and usually with `fork_session`, to branch from an earlier point. Python Agent SDK 0.2.137 or later is required.

**What is `resume_drops_turn` for?**
It states which turn you expect the truncation to discard. You pass the UUID of the user prompt that belongs to that turn. If the discarded range holds entries that can't be attributed to it, the CLI refuses the resume.

**Are the two UUIDs the same?**
They identify different things. `resume_session_at` points at the final message that is kept, while `resume_drops_turn` points at the user prompt whose turn is dropped. In an "undo my last request" feature, the code would look like this, with all three variables holding IDs your app recorded:

```python
options = ClaudeAgentOptions(
    resume=session_id,
    resume_session_at=last_kept_message_uuid,
    resume_drops_turn=undone_prompt_uuid,
    fork_session=True,
)
```

**Do I need to update Claude Code separately?**
Not if you use the bundled CLI. `resume_drops_turn` needs SDK 0.2.137 or later and Claude Code v2.1.223 or later, and the CLI bundled with those SDK versions satisfies the second requirement.